**Q: MCP App to Claude message: which method, which fields?**

Call `app.sendMessage` in the script of the view, meaning one rendered instance of your MCP App's UI in Claude. Pass two fields. Set `role` to `"user"`, and put the message in `content` as `text` blocks. Claude receives the call as a `ui/message` request. In TypeScript, where `app` is a connected `App` from `@modelcontextprotocol/ext-apps`, the call looks like this:

```ts
const { isError } = await app.sendMessage({
  role: "user",
  content: [
    { type: "text", text: "Plan three dinners from this shopping list: milk, eggs, rice, and spinach." }
  ]
});
```

Make the call when the user clicks or presses a key in the view. Claude acts on the message only with the user's agreement.